**Fallback middleware versus server-side fallback**

The fallback middleware in the Claude SDK returns an error for any request that enables Resumable Messages, the beta feature for continuing paused turns. It also doesn't work with the SDK's automatic resuming. The replacement is server-side fallback, where that is available. One limit comes with it: when the SDK resumes automatically, only the first request of a turn can fall back on the server.